**Is it true intruders can spread beyond the first compromised machine in about half an hour?**

Yes, that was the average CrowdStrike reported. It found that in 2025 criminal intruders took 29 minutes on average to move from the first system they compromised to another, and the fastest took 27 seconds. Anthropic's post "Seven security projects for defenders to start now" (December 18, 2026) cited that finding along with one from Palo Alto Networks Unit 42: in the fastest quarter of cases Unit 42 investigated, attackers went from initial access to data exfiltration in 72 minutes. The post concludes that a low-severity alert can become a serious incident before anyone has opened the ticket.